# Something is missing after the automatic copy in Claude Desktop on 3P

Claude Desktop on third-party (3P) can automatically copy sessions stored on the computer under an earlier third-party configuration. Match the missing item to its cause.

**claude.ai conversations or projects.** These are outside the automatic copy. Bring them in with the import wizard, which is off until an administrator sets `claudeAiImport` with `enabled` set to `true`.

**A local session.** The import wizard also handles local sessions the automatic copy left out. If the administrator set `allowedOrganizationUuids`, the wizard's option to import earlier sessions on this computer is turned off.

**Sidebar pins or session groups.** When the copy ran on a version before 5.11492.0, the pins of your projects and the custom groups of your sessions arrive the first time the app starts on 5.1231.0 or later.

**Earlier versions of live artifacts.** These come at that same first start, but only if the automatic copy is still on. Under the same condition, projects, scheduled tasks, and instructions arrive for people who had no earlier sessions.

**A project's files.** A copy made before 5.11492.0 may not have kept the original folder, in which case the project's **Folder** dialog shows **Empty folder**. Click **Add** beside **Folder**, select **Choose a different folder** (after **Choose a folder**, if the menu shows it), and pick the original folder. Then remove the empty folder with the **x** on its row. Copied sessions keep using the empty folder, so begin a new task to reach the files.